**Short-answer exercises on Linked billing, with model answers**

These exercises cover Linked billing, a beta feature of the Claude API. An app that uses it bills requests to organizations that people have linked to it, and its **Test users** list names who may link before it is live.

**1. A colleague calls the testing phase a sandbox. Correct the description.**
Testing spends real money. When the app bills a request to a test user's organization, Anthropic charges that organization on the same basis as any customer.

**2. A stakeholder who was never listed opens the approval page of an unpublished app, then returns to the app. What does each side see?**
The approval page refuses the stakeholder because they are absent from the **Test users** list. On their return, the app receives `access_denied`.

**3. State what a developer needs before starting, and the route to customers.**
The developer needs the Admin role in their organization and an app that is set up for Linked billing. To reach customers, they prove their domain and publish the app, and Anthropic then reviews it.

**4. Which organizations avoid that review?**
The review is skipped for an organization that Anthropic invoices for its API usage.

**5. The Claude Console refuses to remove a saved test user. Give a likely cause and the fix.**
The **Settings** tab has unsaved edits. Clicking **Save changes** or **Discard** clears the block. The developer then removes the address and confirms with **Remove**, which takes effect without another save. Because removal ends every connection that the person approved, it deserves a check beforehand.